**Who runs the tools that the LLM requests during MCP sampling?**

After a language model asks for a call such as `get_weather` during a tool-enabled `sampling/createMessage` exchange, something has to carry it out. The model only states the request as a `tool_use` block, and the client hands that response back without executing it. Execution falls to the MCP server that sent the sampling request. Such requests are permitted only toward clients with the `sampling.tools` capability. Protocol version `2026-07-28` deprecates sampling: new implementations SHOULD NOT adopt it, while existing ones SHOULD switch to direct integration with LLM provider APIs.